**The `cmek` and `storage` parameters of a data controls update**

`cmek` and `storage` are the two controls that can be sent to the Claude API's beta Update Google-Managed Project Data Controls endpoint:

```
POST /v1/organizations/providers/google/projects/{project_number}/data_controls
```

`cmek` is the customer-managed encryption key control, and `storage` is the customer-owned storage control. A request sends `cmek`, `storage`, or both. Whichever one is left out keeps its control as it is.